Switching between a chat window and a separate translation dashboard all day wears on a product manager at a mobile app company. She drafts release notes with Claude, then leaves to handle the translation work elsewhere, and she wonders whether both could happen in one place.

Her team keeps its translations in Smartling, and the Claude marketplace carries a Smartling plugin for this purpose. The plugin is an MCP server, a connector that gives an AI assistant access to another service's tools. Its listing says it brings Smartling's translation and localization tools directly into the assistant. From there she can translate content and manage Smartling projects, jobs and quality issues without opening another window. To set it up, she goes to the Smartling page in the marketplace at claude.com/marketplace/plugins/smartling and chooses "Add to Claude."